`client.beta.organization.spend_limits.delete`, a Python SDK method, calls `DELETE /v1/organizations/spend_limits/{spend_limit_id}` to clear a per-user override, the spend limit set for one member. Once it is gone, the member falls back to any default inherited from a seat tier, group, or the organization. Those seat-tier, group, and organization-level rows cannot themselves be deleted through this endpoint. It is part of the Spend Limits API for Claude Enterprise organizations only, and the Enterprise Admin API key needs `write:spend_limits`.

```python
import anthropic

client = anthropic.Anthropic()

deleted = client.beta.organization.spend_limits.delete("spl_01RsTuVwXyZaBcDeFgHiJk")
print(deleted.id)
```